A recipe platform's chat helper, built on Claude Sonnet 5, resends the same long instructions with every message. The developer already uses prompt caching, which bills repeated prompt tokens as cache reads, and wants to know what switching to Claude Sonnet 5.5 changes in the price list.

One line changes. Claude Sonnet 5.5 charges the same as Claude Sonnet 5 for everything except cache reads, which cost half as much. Sonnet 5.5 cache reads are $0.10 USD per million tokens, down from its launch price of $0.20 USD. That figure belongs to Sonnet 5.5; cache-read prices differ by model.

To estimate the effect, the developer should take the cache-read tokens from usage records and price them at $0.10 USD per million. A spreadsheet still holding the launch price overstates that line. A trial on real conversations shows whether token use shifts too.